A research group that wants to call the Claude API can draw on up to $500 in credits each month through the Claude Team plan for scientists. The amount is built from $100 USD for every Premium seat plus $20 USD for every Standard seat, combined into a single shared balance. Eight Premium seats would add up to $800, but the cap holds the balance at $500. Such monthly API credits are included with Claude Max, Ultra, and Team plans.